**Troubleshooting: break reminders and quiet hours in Claude**

Break reminders (a nudge after a set amount of daily time with Claude) and quiet hours (light friction during windows you reserved for something else) are in beta on Free, Pro, Max, and Ultra plans.

**Symptom: You turned off the monthly recap, but reminders still appear.**

This is expected. In the older Settings layout, the monthly recap at Settings > Reflect carries a "Set quiet hours and breaks" link, which can make the controls look like part of the recap. They work independently of it, and turning the recap off doesn't clear them. Remove them on their own settings page instead: clear the dropdowns to remove a break reminder, and click a day to deselect it to remove quiet hours from that day.

**Symptom: There is no Wellbeing page in Settings.**

Break reminders and quiet hours are created, edited, and removed under Settings > Wellbeing. The older Settings layout uses a different name, Settings > Time and focus. Look for either one in Claude on the web or in Claude Desktop, where these controls are set.

**Symptom: You never opened your recap and wonder whether you must do so first.**

No visit to the recap is needed. Go straight to Settings > Wellbeing, or Settings > Time and focus in the older layout.

**Symptom: A reminder appeared and you think you've hit your plan's usage limit.**

Break reminders and quiet hours are boundaries that you chose yourself, and they are separate from your plan's usage limits. Neither is a hard lock, so you can continue past either one.